**Q: If I set `allowedChannelPlugins` in Claude Code, are my entries added to the default list?**

They replace it. Claude Code has a default list of plugins that are allowed to push channel messages, and the `allowedChannelPlugins` managed setting substitutes your list for that default. Any plugin from the default list that you still want pushing channel messages has to appear in your list too.

The key has a prerequisite: it requires `channelsEnabled: true`. If your list seems to have no effect, check that setting first. Because `allowedChannelPlugins` is a managed setting, an administrator delivers it through server-managed settings, an MDM policy, or a `managed-settings.json` file.